Two teammates disagree. One says their MCP connector is with Anthropic, because there is a comment from Anthropic on it. The other says nothing is pending. Meanwhile, nobody watches the mailbox they listed as the main contact.

The status card on the connector's page in the Claude directory developer portal, at claude.ai/directory/manage, settles it. **Draft** means nothing has been sent to Anthropic yet and the developers act next. A draft can still carry a note from Anthropic if the submission was sent back and saved again, so a note doesn't prove a review is underway.

**In review** means Anthropic is checking the listing and acts next. At that stage the mailbox matters, because a reviewer who needs anything emails the submission's primary contact.